Which Opus version is cheapest for asynchronous bulk jobs? On Claude's Batch API, the lowest Opus rate is $2 per million input tokens and $10 per million output tokens, shared by Claude Opus 5.6 and Claude Opus 5.5. Next come Claude Opus 4.5, 4.6, 4.7, 4.8 and 5 at $2.50 and $12.50. The highest listed figures, $7.50 and $37.50, go with two older models: Claude Opus 4, retired except on Claude Models on Google Cloud (Google managed), and Claude Opus 4.1, retired except on that platform and Bedrock.